**Will retired Claude models ever come back?**

Anthropic aims someday to make past Claude models publicly available again in some form, and it is taking early steps toward ensuring that models are preserved after retirement. This is a stated aim for the future, described as "someday" and "in some form," so it isn't something to plan around when your current model is deprecated. For now, maintenance overhead and capacity constraints do not allow Anthropic to keep past models publicly available. In the meantime, Anthropic suggests experimenting with newer models as soon as a deprecation is announced, so you can find the best alternative before retirement.